**Q: I'm the IT admin rolling out Claude Code for our HIPAA-ready org. Which knobs control what it runs and reaches on developer machines?**

Set them in Claude Code's managed settings. Each concern has its own control:

* **Commands Claude runs**: permission rules
* **Hosts that sandboxed shell commands connect to**: required Bash sandboxing, paired with a locked list of allowed hosts
* **Hooks and mods added by developers and their plugins**: the `allowManagedHooksOnly` key (check what still runs when it's set)
* **MCP servers that load**: managed MCP configuration, such as a server allowlist
* **Sources for plugin installs**: a marketplace allowlist or blocklist

Gaps remain. Hooks, local MCP servers, and mods run outside the sandbox, and by default developers can exclude commands from it. Device management and firewall tools limit anything else on the computer.